**Organizing a large build request under headings**

Building a full user management REST API with authentication, validation and comprehensive testing involves many requirements, and they can be sorted into labeled parts. Those parts include the tech stack, the functional requirements, the API endpoints expected and the data model. Anthropic presents a Claude Code prompt arranged like this in the appendix of its guide "Scaling agentic coding across your organization" and calls it the "well-structured prompt example".